The USAFacts Government Data Connector, which connects Claude to government data organized and maintained by USAFacts, comes with four tools. Its Claude marketplace listing names them under the heading "Tools", in this order:

```
call_source_tool
get_source
get_source_tools
list_sources
```

Each of the four names contains the word "source" or "sources", and the listing gives the names without further description.